**Q: I'm putting model migration deadlines on our team calendar. What's marked "deprecated" for Claude, and what dates do I enter?**

Two models carry the Deprecated status, meaning they are retiring soon but aren't retired yet. Claude Opus 4.5 retires on Jan 22, 2027, so that one gets a firm calendar entry. Claude Mythos Preview, whose ID is `claude-mythos-preview` and which has no alias, has a retirement date that is still TBA, so there is nothing to enter for it so far.

Those statuses hold for the Claude API, Claude Platform on AWS, Microsoft Foundry and Claude Models on Google Cloud (Anthropic managed). If your traffic goes through Amazon Bedrock or Claude Models on Google Cloud (Google managed), they don't apply, because those platforms keep their own schedules.